**Matching the client authentication that a token endpoint expects**

OAuth token endpoints differ in how they authenticate a client, and a refreshable `mcp_oauth` vault credential for an MCP (Model Context Protocol) server must say which method applies. If the endpoint reads the secret from the POST body, choose `"client_secret_post"`; if it uses HTTP Basic authentication, choose `"client_secret_basic"`. Both need `client_secret`, between 1 and 512 characters. An endpoint requiring no client authentication takes `"none"`. In the beta Claude API call `POST /v1/vaults/{vault_id}/credentials`, the choice is the `type` of `refresh.token_endpoint_auth`.

```json
{
  "token_endpoint_auth": {
    "type": "client_secret_post",
    "client_secret": "YOUR_CLIENT_SECRET"
  }
}
```